A purchasing manager hears that a defect investigation now ranks a bought-in material as the most likely cause. He wants to know how that finding reaches the sourcing side of the work.

In the `inspection-to-capa` skill of Claude for Manufacturing, step 5 ranks candidate causes rather than naming a single verdict. When the leading candidate points at purchased material, the supplier-caused flag is raised.

That flag is the trigger into Chain 5 of the plugin, the skill named `supplier-escape-to-alternate-source`. `inspection-to-capa` is itself Chain 2, so the flag is the handoff from the quality chain to the supplier chain. The stated condition concerns the leading candidate among the ranked causes.